**Q: Each eval pass on our Claude app costs real money, so I'd like to ship three unrelated fixes per round. Is that ever acceptable?**

In one situation only. Ordinary rounds of eval hill-climbing (change the app, rerun the fixed eval, keep or revert) carry a single hypothesis about why cases fail, in one patch. Knowing which change produced which effect is part of the loop's discipline, and three unrelated fixes in one run obscure that.

The exception is a breadth pass, which combines fixes for gaps that are each too small to measure alone against the noise floor, the eval's run-to-run score variation. If any of your three fixes is large enough to detect by itself, give it its own round. A single root-cause fix that edits several places isn't bundling.